Halfway through connecting a library's book-recommendation kiosk backend on App Engine to the Claude API, a developer gets stuck. They know the Google service account's email address, but Anthropic's setup also calls for a long number they have never seen.

That number is the service account's numeric unique ID. It goes in `claims.sub` of the federation rule, the part of Anthropic's Workload Identity Federation (WIF) that says which Google identity tokens may be traded for a Claude API access token. The gcloud CLI prints it:

```bash
gcloud iam service-accounts describe inference-worker@my-project.iam.gserviceaccount.com --format='value(uniqueId)'
```

Swap in the kiosk backend's own account address. The output is a value such as `104892101234567890123`, and every digit of it goes into `claims.sub`. A shortened version used as a `subject_prefix` is not an option for Google tokens, because the ID has no stable prefix.